Exactly one MCP server URL, written in full and with no other server beneath its path, is what should be listed for a Keycloak realm that accepts workload authorization grants from self-hosted Claude Managed Agents. This matches the realm's design, since each realm is made for a single MCP server. The person who lists the URL is the deployment's operator, at the Keycloak administrator's request.